Mateo's real-estate app connects Claude to an outside server whose tool produces floor-plan pictures. Until now he has had that tool describe each plan in words, and his TypeScript code joins the pieces of every tool result together as strings.

Version 1.23.0 of the Anthropic TypeScript SDK, released on 2026-12-18, added images in MCP tool results. MCP is the open standard over which his server offers its tool. To use the feature, Mateo sends the beta header value `mcp-client-2026-11-21` in place of earlier MCP beta headers.

His string-joining code needs a change too. In the beta types, the items of `mcp_tool_result` content became text or image blocks, so code that assumes text has to check each item's type. Mateo loops over the content, keeps joining the text blocks, and passes image blocks to the part of his app that displays pictures.